After getting token requests to work on her library catalogue's remote MCP server, Ingrid tidied up by switching her whole authorization service from JSON parsing to form parsing. Existing Claude connections keep renewing, but new connections now break at the step where Claude introduces itself to her server.

That step is Dynamic Client Registration (DCR), in which Claude registers itself as an OAuth client, and it uses a different content type from the token step:

* `/register` uses `application/json`, per RFC 7591 section 3.1.
* `/token` must accept `application/x-www-form-urlencoded`, per RFC 6749 section 4.1.3, which Claude uses for the initial token exchange and for refreshes.

One body parser shouldn't be assumed to work for both. Ingrid restores JSON parsing for `/register` and keeps the form-urlencoded parser for `/token`.